**Why a coding agent sometimes does too much or too little work**

Tomás builds internal dashboards and has noticed that he wants different behavior on different days. For renaming a column he wants Claude Code to make the edit and stop. For an intermittent data bug he wants it to read widely, run checks and keep going. He has been typing "be quick" or "be thorough" at the end of every prompt.

The control he needs is the effort level in Claude Code, which tells the model how many resources to spend on the task in the prompt. At the lowest level, the model tries to meet the prompt's objectives with fewer tool calls, fewer tokens and less work overall. At the maximum, it is told that it can and should use as many resources as it needs.

```
claude --effort low
claude --effort max
```